**`context.add_dirs` in a plugin eval `case.yaml`**

`context.add_dirs` lists the fixture directories that Claude is able to read while a Claude Code plugin eval case runs under `claude plugin eval` (v2.1.269 or later). It sits in the `context` block of the `case.yaml` beside `prompt.md`. The case below opens `resources/` for reading and also names a script, `fixture.sh`, that seeds the workspace when `--scaffold` is passed.

```yaml
schema_version: "1.1"
name: changelog-from-diff
tags: [smoke]
context:
  scaffold_script: fixture.sh
  add_dirs: [resources]
```